**Do my JSON payloads and response parsers survive a switch from the first-party Claude API to Claude Platform on AWS, or is it a different schema like Bedrock Converse?**

They survive. Claude Platform on AWS serves the Claude API at `/v1/{endpoint}`, so request and response shapes match the first-party Claude API. Converse and InvokeModel belong to Amazon Bedrock's `bedrock-runtime` endpoint, a different offering.

Three things around the payload do change:

1. **Base URL:** `aws-external-anthropic.{region}.api.aws`.
2. **Authentication method:** AWS credentials, or an API key generated in the AWS Console.
3. **Header:** `anthropic-workspace-id` on inference and resource requests.

Some platform features differ or aren't supported on Claude Platform on AWS, so review the ones you depend on.